# How to Configure a Zoom General App for RTMS Meetings and Webinars

These steps come from the `zoom-rtms` skill in the partner-built Zoom plugin for Claude (GitHub repository `anthropics/knowledge-work-plugins`). They prepare a Zoom app to use Realtime Media Streams (RTMS), Zoom's service for delivering live meeting media to a backend. The procedure covers meetings and webinars, both of which use a General App.

1. Open marketplace.zoom.us and choose Develop, then Build App.
2. Select **General App**, then **User-Managed**.
3. Under Features, open Access and turn on **Enable Event Subscription**.
4. Choose Add Events, search for "rtms", and select the events described below.
5. Go to Scopes, choose Add Scopes, search for "rtms" again, and add the scopes described below.

## Events

The meeting events are `meeting.rtms_started` and `meeting.rtms_stopped`. Two more, `webinar.rtms_started` and `webinar.rtms_stopped`, apply only if the app uses webinars.

## Scopes

Scopes are the permissions that the app requests. The skill lists four for meetings and a parallel set of four for webinars.

| Data | Meeting scope | Webinar scope (only if using webinars) |
|---|---|---|
| Audio | `meeting:read:meeting_audio` | `webinar:read:webinar_audio` |
| Video | `meeting:read:meeting_video` | `webinar:read:webinar_video` |
| Transcript | `meeting:read:meeting_transcript` | `webinar:read:webinar_transcript` |
| Chat | `meeting:read:meeting_chat` | `webinar:read:webinar_chat` |

A meetings-only app finishes with two events and four scopes. An app that handles webinars as well as meetings finishes with four events and eight scopes.